**Sample prompts that the zoom-mcp skill sends to REST**

The `zoom-mcp` skill of the Zoom plugin, in the `partner-built` folder of Anthropic's `knowledge-work-plugins` repository, lists four prompts that should route to the Zoom REST API instead of Zoom MCP:

- "Create a 45-minute design review for next Tuesday."
- "Move my Q1 planning meeting to Friday at 3pm Pacific."
- "Delete the team sync meeting scheduled for March 10th."
- "Show me all my scheduled meetings for this week."

In order, they ask to create, reschedule, delete and list meetings.